**New to this plugin. If setup-zoom-mcp shows a placeholder I don't recognize, I'm supposed to look in CONNECTORS.md, right? Also, are there companion skills?**

That's right. The setup-zoom-mcp skill in the partner-built Zoom plugin, in Anthropic's knowledge-work-plugins repository, points to CONNECTORS.md for two situations: when you see unfamiliar placeholders, and when you need to check which tools are connected. As for companions, the skill names two related skills, `design-mcp-workflow` and `choose-zoom-approach`. The setup-zoom-mcp skill itself plans a Zoom MCP workflow and decides between MCP alone and a hybrid of the REST API with MCP, and relevant skill links are one of the items in its output.